**Exercise: predict the verdicts of a Python URL policy**

In the Python SDK's browser toolset (beta), a URL policy is a function that refuses a `navigate` URL by raising `ToolError`, imported from `anthropic.tools`. The check below is an example and is not a production policy.

```python
ALLOWED_HOSTS = ("example.com", "iana.org")
SCHEME_PREFIX = re.compile(r"[a-z][a-z0-9+.-]*:", re.IGNORECASE)

def is_allowed(url: str) -> bool:
    if url.lower() == "about:blank":
        return True
    with_scheme = url if SCHEME_PREFIX.match(url) else f"https://{url}"
    try:
        parts = urlsplit(with_scheme.replace("\\", "/"))
    except ValueError:
        return False
    host = parts.hostname or ""
    listed = any(host == name or host.endswith(f".{name}") for name in ALLOWED_HOSTS)
    return parts.scheme in ("http", "https") and listed

def url_policy(context: BetaURLContext, url: str) -> None:
    if not is_allowed(url):
        raise ToolError(f"blocked: {url} is not on an allowed host")
```

A driver, meaning your subclass of `BetaAbstractBrowserToolset20260801`, receives the policy as `MyBrowser(backend, url_policy=url_policy)`. Decide what happens to each URL before reading the answer.

1. `www.iana.org/domains` is allowed. No scheme is found at the start, so `https://` is prepended, and the host ends with `.iana.org`.
2. `notexample.com` is refused. The host neither equals `example.com` nor ends with `.example.com`.
3. `ABOUT:BLANK` is allowed, because that single exception is compared in lower case.
4. `ftp://example.com` is refused. The host is listed, but only `http` and `https` pass.
5. `https://other.test\@example.com` is refused. A browser reads a backslash as a slash in a web URL, so the check converts it, and the host becomes `other.test`.

Follow-up: what does the driver's `navigate` member see in case 1? It gets `input.url` exactly as Claude wrote it, without a scheme, so the example backend's `goto` adds `https://` too. The same field can also hold `"back"`, `"forward"` or `"reload"`, and the member reports the page's `url`, `status` and `title`.

Even with a policy in place, a clicked link or a redirect can still lead the browser to loopback, link-local or private addresses.